A tool definition in the Claude API is an object with three fields: `name`, `description` and `input_schema`. The `input_schema` describes the tool's arguments. It has `"type": "object"`, a `properties` map holding each argument's type and description, and a `required` list naming the mandatory arguments. This is the `weather` tool from the Claude Cookbook's extended thinking example for Claude Sonnet 5.5, as a Python dictionary:

```python
{
    "name": "weather",
    "description": "Get current weather information for a location.",
    "input_schema": {
        "type": "object",
        "properties": {
            "location": {
                "type": "string",
                "description": "The location to get weather for.",
            }
        },
        "required": ["location"],
    },
}
```